**Strict tool use and zero data retention**

Strict tool use (`strict: true` on a tool) guarantees schema validation of tool names and inputs, and it runs through the same grammar pipeline as the rest of Claude structured outputs. It therefore shares their zero data retention (ZDR) status on `/v1/messages`: eligible on a qualified basis, with restrictions for Covered Models. The JSON schema is cached for up to 24 hours since last use. Prompts and outputs aren't retained beyond the API response, unless a model's own data retention requirements apply or retention is needed to comply with law or combat misuse.